`tool_type` is the `tool_info` field giving the versioned type of a tool that Anthropic defines, for example `web_search_20250305`. Inference hooks (Claude Enterprise only) include it in tool call frames for every platform tool (one the Claude API runs) and some client tools. An AI security server should compare the whole string, as in the Python line below, without extracting a name or date. The sibling `toolset_name`, such as `"crm"` for an MCP server's `crm_search` tool, names the server or tool group and isn't a stable identifier.

```python
is_match = info.get("tool_type") == "web_search_20250305"
```